Before approving outbound traffic from a new build server, the network administrator at a solar-panel installer asks which hostname and path the deployment script contacts when it lists the company's agents. The developer only knows the terminal command.

The `ant` CLI, which calls the Claude API from the command line, answers this when run with the global `--debug` flag. It prints the HTTP request and response to stderr:

```bash
ant --debug beta:agents list
```

The trace begins with these lines:

```text
GET /v1/agents HTTP/1.1
Host: api.anthropic.com
```

So listing agents, a beta resource, is a `GET` request to the path `/v1/agents` over HTTP/1.1, and the host is `api.anthropic.com`. The `--base-url` global flag overrides the API base URL, so a script that passes it should be traced with that flag included.